Updating or deleting a profile on Claude Platform uses code shown on the `manage-profiles` docs page, while creating one and attributing requests to it uses the per-SDK code on `attribute-requests`. A team unsure whether it needs profiles at all can begin with `how-user-profiles-work`, which says who does. The three pages describe one feature for attributing requests to profiles, named User Profiles.